To keep a Claude skill under Terraform as code, you need a resource that describes a directory of files whose root holds a `SKILL.md`, since that is what a skill consists of. The Anthropic Terraform provider, which is public beta software published under the source address `anthropics/anthropic`, supplies one. Its name is `anthropic_skill`, and a declaration begins like this:

```terraform
resource "anthropic_skill" "example_skill" {
```